**When to enable extended thinking**

Extended thinking, Claude's feature for reasoning before a final response in the Claude API, should be turned on according to the results of prompt evaluations. The recommended order is to run the prompts without thinking first and then optimize the prompt thoroughly. If accuracy still falls short of requirements after that work, enabling extended thinking is worth considering. Its added cost and latency are the reasons to use it judiciously.